A developer who is already signed in wants to run one command against a local test server with a different credential, and leave his saved login untouched.

Two environment variables in the QuickDesign CLI (`@quickdesign/cli`) handle this. `QUICKDESIGN_BASE_URL` overrides the API base URL, which defaults to `https://app.quickdesign.io`. `QUICKDESIGN_TOKEN` overrides the stored token and takes precedence over `auth.json`, the file in `~/.config/quickdesign/` where `quickdesign login` saves credentials. He sets both in front of the command, using a Supabase JWT as the token:

```bash
QUICKDESIGN_BASE_URL=http://localhost:3001 \
QUICKDESIGN_TOKEN=<supabase-jwt> \
quickdesign spy brands
```

The precedence rule also explains a common surprise. If `QUICKDESIGN_TOKEN` is still set in a shell, the QuickDesign CLI uses that value even when `auth.json` holds a token from a browser login.